**A form that posts to an unlisted host**

Claude opens an approved page and submits a form whose target is a host you never approved. The request can go through, as can a clicked link, a redirect, or an embedded image or script. Blocking them starts with egress rules on the container. Your driver may add a check in its request hook if it supports interception, though Playwright's `context.route` style of hook is blind to redirect hops, service-worker requests and WebSocket handshakes. The gap exists because the URL policy of Anthropic's browser toolset (beta in the Python and TypeScript SDKs) reviews only `navigate` URLs.